**"ANTHROPIC_API_KEY is not set" (Agent SDK workshop)**

"ANTHROPIC_API_KEY is not set" is the error shown when an agent in Anthropic's Python Agent SDK workshop (anthropics/agent-sdk-workshop) cannot find the API key. The three likeliest causes, in order, are:

1. `.env` was never created. Copy the template and edit the copy.
2. The key went into `.env.example`, which is only a template, instead of `.env`.
3. `.env` was moved. It loads from the repo root, so the agents will not find it elsewhere.

```bash
cp .env.example .env
```